**Q: My model isn't one of the two that get remaining-context updates. Which Claude API feature should I look at to state a budget, and is it GA?**

Look at task budgets, the Claude API feature for giving a model an explicit budget. Two conditions apply: task budgets are in beta, and they work only on models that support them, so confirm support for your model before designing around them.

They're separate from context awareness, the automatic tracking of remaining context that only Claude Sonnet 4.5 and Claude Haiku 4.5 have. The API injects context awareness tags for those two models alone, and developers never send the tags themselves, so copying them into your prompt isn't the route.